To ask Claude what it picked up from memories you imported from another AI provider, you can open a new conversation that begins, "I updated my memory. What did you learn about me?" In the legacy memory experience (still in a small number of Team and Enterprise organizations), the button that sends this prompt is "See what Claude learned about you". Allow for the wait of up to 24 hours before memory updates, and note that the experimental import may miss some items.